`files/_data.jsonl` carries the content of a Claude Data dashboard (`claude_dashboards`) or a Claude Motion film (`claude_motion`) inside the ZIP archive that the Compliance API's Download Code Artifact Content endpoint returns. Among the things it leaves out are each person's private content, results saved by other organizations, and any collection that the app doesn't export. A collection is named in the `collection` field of each `record` line in the file.